`/seo-audit`, from the Marketing plugin in Anthropic's anthropics/knowledge-work-plugins repository, uses connected tools during its keyword research step. If SEO (search engine optimization) tools are connected, it pulls keyword data, search volume, keyword difficulty scores and ranking positions automatically, and it identifies where the site is gaining or losing ground. If product analytics are connected, it cross-references keyword targets with actual organic traffic data to validate which keywords drive visits and conversions.